If clipboard access is unavailable or fails on a page from Anthropic's Small Business plugin, the owner can still copy by keyboard. The script highlights the `<pre>` text using `document.createRange()` and `window.getSelection()`, then changes the button to "Selected — press Cmd/Ctrl+C". In the normal case, `copyBlock(btn)` succeeds with `navigator.clipboard.writeText` and the button reads "Copied" for 1500 ms. The backup path in the copy block script is `fallbackSelect(btn)`:

```js
function fallbackSelect(btn) {
  const range = document.createRange();
  range.selectNodeContents(btn.nextElementSibling);
  const sel = window.getSelection();
  sel.removeAllRanges();
  sel.addRange(range);
  btn.textContent = 'Selected — press Cmd/Ctrl+C';
}
```